# Worked example: auditing a Playwright suite with `testdino-audit`

Suppose a user with the TestDino plugin installed writes, "Run a TestDino audit on my Playwright tests." The request names a TestDino audit explicitly and targets Playwright automated test code, which is the only situation the `testdino-audit` skill is meant for. The skill, published in the anthropics/claude-plugins-community GitHub repository, routes the work through the audit tools of the TestDino MCP server. Its preferred flow gives Claude five steps.

**Step 1: identify the project.** If `projectId` is not yet known, Claude calls `health`.

**Step 2: fetch the audit context.** This call is read-only. On a server with the current tools it is `get_audit_report` with:

```text
action: "context"
```

On a server that exposes only the legacy `test_audit` tool, the call uses `action: "analyze"` and leaves out `score`. Until the context comes back, Claude is told to write no findings, no score and no headings.

**Step 3: review locally.** Using the returned context, Claude reviews the local Playwright target and records its findings in a local markdown file, for example `TEST-AUDIT.md`.

**Step 4: submit.** The completed report has two parts, a score and a markdown report. The current tool for sending it is `submit_audit_report`. The legacy route is `test_audit` with `action: "analyze"` again, this time accompanied by `score` and `markdownReport`.

**Step 5: look back.** Audits that were submitted earlier can then be browsed or retrieved.